**Two kinds of output, only one of which goes back**

Because the Claude API replays an interrupted block on resume, the client has no reason to resend it. A paused response therefore separates its output: whole blocks, such as a completed `thinking` block, go in `content`, while partial output, such as an `incomplete_text` item, goes in `incomplete_content`. The resuming request includes the first group and omits the second. This split is part of Resumable Messages, the beta feature that continues one assistant turn across several requests.